`version`, in a request that updates a Claude Managed Agents agent, controls whether the update is conditional. It stopped being required on July 22, 2026. Including it turns on optimistic concurrency, meaning that the supplied value is checked and a mismatch is rejected with a 409 error. Leaving it out skips the check, and the update is applied unconditionally.